Tidying the list of memory curation jobs in a Claude Managed Agents workspace does not cost you the memories those jobs produced. A finished dream (research preview) can be hidden from default list responses while staying readable to anyone who requests it by ID. Its output memory store is untouched by this, so deleting or archiving that store is a separate action taken through the Memory Stores API. The operation that hides the dream in this way is archive.